**Q: I asked Claude, in a Claude Code session behind our self-hosted Agent Proxy, to spin up another session for me. It came back with "nothing was done" and something about "behind your organization's agent proxy". Is the proxy broken?**

That error doesn't point to a broken proxy. When a message contains both `nothing was done` and `behind your organization's agent proxy`, Anthropic refused Claude's call to one of the built-in session tools. One example is Claude trying to start a session in an Anthropic-hosted environment from a session behind the proxy, which may be what happened here. If you want a session in another environment, start it yourself at claude.ai/code.